Marc DeSantis, Senior Director responsible for the AI Center of Excellence at World Wide Technology (WWT), described the company's Claude rollout as "a year-long hackathon, for lack of a better term." In Anthropic's case study he said WWT was now trying to figure out what levers to pull, what constraints to put in place and what kind of governance to add. With hundreds of uses running, the company's stated next step was to focus on those that deliver the most value to WWT and its customers.